**Skipping refusal handling when I never opted in**

*My team never turned on any safety feature. Surely our streams can't end in a refusal, so I can drop that branch?*

Keep the branch. Streaming refusals, where a safety classifier stops a Claude response mid-stream for a possible policy violation, are always on. That holds for the Messages API and for Managed Agents alike, so they apply without any opt-in from you.

What differs is how you notice one. A Messages API stream finishes with `stop_reason` `"refusal"`. A Managed Agents turn ends, the session goes idle, and the `session.status_idle` event shows `"refusal"` in `stop_reason.type` or `stop_details.type`. Your app may already have displayed part of the text by then, and your handler has to discard it.